Sam is building a transcript viewer for a newsroom's research agent. User messages already come with a time attached, but for Claude's replies he has been stamping the moment his server received them.

The Claude Agent SDK for TypeScript closed that gap in version 0.3.211, which added `SDKAssistantMessage.timestamp` to the live stream. The value is in ISO-8601 format and matches the field on `SDKUserMessage`. Older emitters omit it, so consumers should fall back to receive time, and Sam's existing stamp stays useful for that purpose:

```ts
const receivedAt = new Date().toISOString();
const shownAt = message.timestamp ?? receivedAt;
```

With this, the viewer shows the message's own time when it is present and the receive time when it isn't.